# Worked example: adding a custom classifier to a subdirectory policy

Ana's team uses Claude Approvals, the GitHub pull request check that reports who still has to approve. She opens a pull request that adds a classifier named `change_risk` and refers to it as `repo/change_risk` from a policy file in a subdirectory.

**First result.** The check is titled **This change breaks a policy file**. Under **Policy files in this change**, she reads "this names no fact and no usable classifier". The name isn't meant to be a fact, and it starts with `repo/`, so she checks whether the definition loads from the expected path:

```
.claude/classifiers/change_risk/def.yml
```

Approvals accepts that path beside the policy file or in a directory above it. Her file is in the right place, but the definition itself is refused. Because a policy file names the classifier, this title means that she fixes the definition in this same pull request. The title **A classifier definition is not valid** would have called for the same step, with its messages in the same place.

**A second message.** The list also contains "no local has this name". Ana used a local that neither this policy file nor any policy file above it defines. Either location is valid, and she adds the definition to this file. She also makes sure that logins and teams are written with no `@`.

**After the merge.** A later pull request shows **Cannot evaluate: classifier outside advisory**. When a policy file is in a subdirectory, some custom classifiers are allowed only under `advisory`, so Ana moves `repo/change_risk` under `advisory`.